The TikTok for Business plugin, which connects Claude to the TikTok Ads platform through a Model Context Protocol (MCP) server, has 24 tools named on its Claude marketplace listing. Six of them are:

```
advertiser_info_get
auth_advertiser_get
bc_get
identity_get
identity_video_get
page_get
```

The remaining names on the listing include catalog, app, audience, creative and reporting tools, along with `smart_plus_ad_create`.